The availability of mid-conversation system messages was corrected on July 15, 2026, superseding earlier notes. The corrected list of models was Claude Fable 5, Claude Mythos 5, and Claude Opus 4.8. The platforms named were the Claude API, Claude in Amazon Bedrock, and Claude Models on Google Cloud (Google managed). Requests using the feature required no beta header.